**Q: I'm new on the finance team and don't yet know our contractor roster. Can the Wingspan plugin for Claude show me who we work with and who hasn't finished their paperwork?**

It can, through the `finding-contractors` component. That component finds, filters and inspects the contractors a company pays through Wingspan, and it is meant for questions such as "who do we pay". Its scope includes who still has onboarding paperwork outstanding and which licenses the contractors share. You could start by asking Claude who the company pays, then narrow the results to the contractors whose onboarding paperwork is still open.